Code that rejects an event for having an `action` outside the five documented values (`attested`, `changed`, `renewed`, `cleared`, `lapsed`) is too strict for the Activity Feed of Anthropic's Compliance API. An unlisted value should flow through, whether it appears in `action`, `control`, or any other field. Extra fields should be ignored, and an omitted key should mean the same thing as `null`. These habits make a parser for Security posture events forward compatible.